**The sentry-autofix host server**

The host of the sentry-autofix quickstart (in anthropics/claude-quickstarts) is the server you run alongside Claude Managed Agents, and it is about 600 lines of TypeScript. It has four parts: a webhook route that receives deliveries from Sentry, one `sessions.create` call per Sentry issue, a loop that answers the agent's one custom tool, and a helper for logging in to Sentry over OAuth.